Building a cover slide from a company PowerPoint template calls for three numbers: the index of the cover layout and the `idx` values of the title and subtitle placeholders. With those known, python-pptx adds the slide and writes both lines of text:

```python
slide = prs.slides.add_slide(prs.slide_layouts[[COVER_IDX]])
for shape in slide.shapes:
    if hasattr(shape, 'placeholder_format'):
        idx = shape.placeholder_format.idx
        if idx == [TITLE_IDX]:
            shape.text = "Company Name"
        elif idx == [SUBTITLE_IDX]:
            shape.text = "Presentation Title | Date"
```

The bracketed names stand in until the template analysis supplies real values. This is the cover slide example in the SKILL.md template of Anthropic's ppt-template-creator skill, from anthropics/financial-services.